The head of customer service at a regional airline is asked by her engineers which ways of reaching support the new Zoom Contact Center integration should be designed around. She needs a list of the possibilities before the planning meeting.

That list appears in the Contact Center Architecture and Lifecycle document of the partner-built Zoom plugin, a Claude plugin in Anthropic's knowledge-work-plugins repository. Its Channel Service Layer consists of four channels: Chat, Video, ZVA, and Scheduled Callback. This layer is the third of four in the architecture, alongside the Integration Surface, Engagement State, and Persistence layers.

The choice matters to her engineers because the plugin's lifecycle has them build or initialize a channel service or client and later start the channel view. If they use the plugin's Campaign Mode pattern, they also release conflicting channel services when switching channels.